**Q: Will Claude start burning tokens on eval runs the moment I point the single-agent-loop-kit skill at my repo?**

It is instructed not to. In Step 1 (Baseline) of Anthropic's single-agent-loop-kit, the first instruction under running the baseline is to ask the person before spending anything. That begins with the probe, the small trial run that comes before the full baseline. Claude tells the person which eval it will use and which two tasks it will probe, and asks for a yes to those few conversations. The larger baseline run needs its own yes later, after the probe has worked and produced a token estimate.